`scripts/run_demo.py` is the launcher for the example verticals in Anthropic's anthropics/commerce-agents repository. A vertical is one of four industry demos (retail, travel, telecom or entertainment), each running the shopping agent and the merchant agent over one catalog. The script takes the vertical as its argument and starts it:

```bash
python scripts/run_demo.py <vertical>
```

Each vertical has a README of its own that lists its ports, prompts to try on both surfaces, and what it adds to the libraries.